A black-box delta is a score difference between two variants of a Claude-powered app that cannot be attributed to any visible cause. In eval hill-climbing it is the weaker kind of evidence, because an unexplained gain may not generalize. When there is a choice, prefer an eval that shows why a variant won, for example through an artifact the agent wrote and later reused, or through a tool-call trace.